**I usually snap a few pictures when something breaks. What will Claude for Manufacturing's breakdown-diagnosis skill pull from them, and will it guess if the shot is bad?**

The skill reads technicians' photos for three things. One is visible damage, leaks, scoring, discolouration and wear patterns. Another is part numbers on the failed component, which shortens the repair. The third is display readings and fault codes on the machine's own panel. On poor shots its instruction to Claude is: "Describe what is visible. Never assert a diagnosis from an unclear image." A blurry photo of a dark housing supports nothing. In the reference's example, Claude reports pooled fluid and discolouration but says it can't tell coolant from hydraulic oil, a distinction that changes the diagnosis.